**I keep seeing "tools, resources, prompts" listed together in Model Context Protocol material. What actually separates them?**

They are the three core primitives, or building blocks, that a Model Context Protocol (MCP) server offers, and the dividing line is who controls each one. Claude, the model, controls tools and decides when to call them. Your application controls resources, so your own code decides when to fetch that data and how to use it. The user controls prompts, which are predefined workflows started through an action in the interface. When you are unsure what kind of primitive you are looking at, ask who decides that it runs: the model, the app, or the person using the app.